Smart-Smoke is a feature that TestChimp MCP runs as part of the QA (quality assurance) workflow it gives Claude for a repository. According to the TestChimp MCP listing in the Claude marketplace, Smart-Smoke executes only the tests that are relevant to a change. Tests with no relevance to that change are left out of a Smart-Smoke run.